**Q: I just created my first dream with the Claude API. The response has no outputs and all the token counts are 0. Did I break something?**

No, that is what a new dream looks like. In the Claude Dreams API (beta), a dream is an asynchronous job that reorganizes a memory store using past sessions, and the create response has `status` set to `pending`. A `pending` dream is waiting to start and hasn't read its inputs yet, so its `outputs` array is empty and every count in `usage` is zero:

```json
{
  "status": "pending",
  "outputs": [],
  "usage": {
    "cache_creation_input_tokens": 0,
    "cache_read_input_tokens": 0,
    "input_tokens": 0,
    "output_tokens": 0
  }
}
```

Poll the dream until `status` becomes `completed`, `failed`, or `canceled`.